The price list for Claude Fable 5.2 (`claude-fable-5-2`) has five per-token rates, each stated per million tokens (MTok). Input is $8 and output is $40. Prompt caching adds three more: a 5-minute cache write is $10, a 1-hour cache write is $16, and a cache read is $0.20. The cache read figure is specific to this model's pricing, since cache read prices differ across Claude models.